An editor at a cooking website wants to see how a rival site is doing: how busy it is, where its visitors come from, how it ranks, and which other sites resemble it. She asks which parts of a market data plugin deal with that.

The Similarweb plugin for Claude includes six tools on website traffic and ranking, as named on its Claude marketplace listing:

```
get-websites-traffic-and-engagement
get-websites-traffic-sources
get-websites-website-rank
get-websites-referrals-agg
get-websites-similar-sites-agg
get-websites-top-sites-by-category-agg
```

Going by the names, the first concerns traffic and engagement, the second traffic sources, and the third a site's rank. The last three concern referrals, similar sites, and the top sites in a category. The listing says the plugin is used through simple prompts, so the editor would ask about the rival site in plain words.